Environment-wide or single-session? That question tells apart the two access credentials of a self-hosted Claude Managed Agents worker. The credential that opens one environment's whole work queue is made by a person in the Console, and its name is `ANTHROPIC_ENVIRONMENT_KEY`. The credential limited to one session is never generated by you. Anthropic attaches it to each claimed work item as `secret`, and its environment variable is `ANTHROPIC_WORK_SECRET`. The first belongs in a secrets manager, while the second goes only into the sandbox serving its session.